Wen's Claude Code extension records benchmark results in the conversation. To find them later, he prefixed each line with a marker string and searched the text for it, then parsed the numbers back out.

Named rows replace that trick. Claude Code 2.1.333 (November 30, 2026) added `name` and `data` to the rows that a mod (plugin code using the `$` API) appends with `$.session.append`. The mod reads them back by name:

```js
$.session.messages({ name })
```

A named row may have no content, so Wen can keep his numbers in `data` alone. The release also covered display: the terminal raises `ui.render` at the row's name, letting a mod draw the row. Where no mod draws it, the terminal shows one dim line of the row's text.